**How to execute one round of `/claude-api hillclimb` in an interactive session**

Each round of this loop tests one change to a Claude-powered app against a fixed eval. Below, `vN/` is the round's directory, N×R is the number of eval cases times the repetitions per case, and the runner is the eval command.

1. **Make the edit in the main session.** Apply the change and record it in `vN/change.*`. These are quick jobs and are not delegated. The analyzer is the only subagent in the loop.

2. **Start the runner with one `Bash` call.** Pass the eval command directly rather than handing it to an `Agent`:

   ```json
   {
     "command": "<your eval runner command>",
     "run_in_background": true,
     "timeout": 5400000
   }
   ```

   The `timeout` here is 90 minutes, suited to an eval expected to take a little over an hour. Choose a value that covers your run, normally at most 7200000 ms. Leaving it out is risky, because a background command with no `timeout` may be stopped after 30 minutes.

3. **Keep working while it runs.** Runs take minutes to hours. The conversation remains available, and the analyzer can be spawned when useful.

4. **Check the disk when the completion notification arrives.** The notification alone isn't proof of a full run. Confirm that `vN/results.jsonl` holds N×R rows and that `vN/summary.json` exists. With 40 cases and 3 repetitions, expect 120 rows. If there are fewer, launch the same command again.

5. **Rebuild the report.** After verification, regenerate `report.html` from the main session with the report builder (full or lite), report the score and path, and choose the next change.